To save typing, Devon entered one wildcard covering every subdomain of his company's domain as the list of places Claude may call. His sign-in server lives on one of those subdomains, and Claude Tag rejected the form: "The allowed hosts can't include the token endpoint's host".

Devon is connecting an authorization server in Claude Tag's federated agent access, where Claude trades an identity token at a token endpoint for an access token and uses it on the **Allowed API hosts**. The message appears when two things are true together. An **Allowed API hosts** entry, or a wildcard in it, covers the host of the token endpoint, and the endpoint's address has no folder of its own, such as `/oauth2` in `https://auth.example.com/oauth2/token`. Devon never typed the token host, but his wildcard covers it and his address lacks such a folder.